`apk add ripgrep` installs a system copy of `ripgrep` on Alpine, which Claude Code can use when its bundled binary doesn't run there:

```bash
apk add ripgrep
```

The package is found in Alpine's community repository. Follow the install by setting `USE_BUILTIN_RIPGREP` to `0`, which switches Claude Code from the bundled binary to the one you just added.